An organization that wants one Claude Code policy for all its engineers can apply it through a dev container, because an identical image and configuration run on each person's machine. The policy goes at the top of the settings hierarchy, which on Linux means a managed settings file at a fixed path that Claude Code reads and gives the highest precedence: `/etc/claude-code/managed-settings.json`.